When the same metric id is recorded both in example rows and on a variant, a hillclimb eval report disregards the variant's number and relies on the rows. A developer who edits the variant-level figure and sees no change in `report.html` has likely hit this rule. Variant-level values count only for metrics absent from every example's `scores`, with a `train_score` pulled from `summary.json` as one such case. The field that holds these fallback values is `variants[].metrics` in the hillclimb state schema (v2).